"Claude for the legal industry" is a guide from Anthropic, published on claude.com, about using Claude in legal work. It does three things. The guide walks through each product, it offers customer examples drawn from across the legal industry, and it shares tips on how to roll out Claude inside an organization. Its listed reading time is 32 minutes.